**Questions and answers for platform engineers: Claude Code 2.1.277 and infrastructure**

These answers cover changes released on September 18, 2026 in Claude Code 2.1.277.

*Our Claude apps gateway can reach outside hosts only through a forward proxy. Can it avoid resolving hostnames itself?*
Yes. The release added `CLAUDE_GATEWAY_PROXY_IS_EGRESS_BOUNDARY=1` for gateways whose only egress, meaning outbound route, is a forward proxy. Every outbound request then hands the hostname to the proxy, with no local resolution.

*We placed a proxy of our own in front of a provider, and it expects fixed headers. Where do they go?*
They go in the `headers:` map on the gateway upstream. The map is optional, it arrived in 2.1.277, and it sends static headers to a proxy that you run in front of a provider.

*Are those two features interchangeable?*
No. The variable changes where hostnames are resolved for a gateway behind a forward proxy. The map adds static headers on an upstream.

*Our workflow scripts build `agent()` prompts in code. Does the safety classifier treat them as user input?*
On Bedrock, Vertex and Foundry, 2.1.277 changed computed `agent()` prompts so they reach the subagent framed as script-authored text. The aim was to keep the safety classifier from reading them as the user.

*Can Claude Tag connect to Pylon's EU host?*
It can. Claude Tag access bundles include a Pylon credential preset, and the release changed that preset so an admin can direct it to Pylon's EU host.